**Scope and lifetime: what belongs to an environment and what belongs to a session**

Sorting the parts of a Claude Managed Agents self-hosted sandbox by what they are tied to makes them easier to handle. In this mode a worker on your infrastructure claims work items from Anthropic's queue and executes tools for a session.

Of the three credentials, two are configured ahead of any session. `ANTHROPIC_ENVIRONMENT_KEY` grants access to one environment's work queue. `ANTHROPIC_WEBHOOK_SIGNING_KEY`, a `whsec_...` value, checks webhook signatures and is relevant only when webhooks wake the worker; with the variable set, `client.beta.webhooks.unwrap()` finds it automatically.

The third credential is tied to a single session. Anthropic issues the work-item `secret`, exposed as `ANTHROPIC_WORK_SECRET`, on the claimed work item, so you never create one. Its holder can post that session's events and can read and write the memory stores attached to that session. It belongs in the sandbox serving that session alone, and never in an image, a shared volume or a log.

Memory stores show the same split. The store itself remains hosted by Anthropic, with version history. The working copy under `/mnt/memory/`, downloaded by the Python, TypeScript or Go `EnvironmentWorker`, is in your hands for as long as the session lasts. Teardown by the worker removes it. A worker that is killed never reaches that step, and the files stay on disk. Where sessions share a filesystem, setting permissions and isolating one session from another falls to you. Memory stores are unavailable for self-hosted sessions on Claude Platform on AWS and on Claude Models on Google Cloud (Anthropic managed).